**Q: Notebooks in Claude Cookbooks get linted exactly as strictly as the other Python code, right? I've got an import halfway down mine.**

No, notebooks get some slack, and your case is covered. The CLAUDE.md file in anthropics/claude-cookbooks says notebooks have relaxed rules in three areas: mid-file imports (rule E402), redefinitions (F811), and variable naming (N803 and N806). An import partway through a notebook falls under the first of these.

The general code style for the repository has three parts. Ruff is the formatter, the line length is 100 characters, and quotes are double quotes. Running `make format` formats the code with ruff, and `make check` runs the format check together with linting.